Researching competitors' ads, then planning, launching and autonomously running search advertising campaigns, is the work one plugin on the Claude marketplace (claude.com) takes on. It does this across Google Ads and Microsoft Advertising (Bing Ads), serving as a paid search and pay-per-click (PPC) agent. The plugin is listed under the name Adspirer Search Ads.